`announce` is included in the Rootly plugin for Claude, an incident management plugin in the Claude marketplace. It drafts a stakeholder-facing status update for an active incident and then posts that update only after explicit confirmation. According to the plugin's listing, it is useful for incident commanders who are pushing public-status-page updates or internal updates.